# Reply to a colleague: your render failure report has three problems

Hi Dana,

I looked at the late result that your chart renderer sends to the Claude Messages API when a job crashes. A late result is one that follows the call's first result, which had `status: "running"`. You asked whether the API is more lenient with those. It mostly isn't: the majority of the errors for tool results in async tools requests cover late results too. This is your block, which also had a screenshot image in `content`:

```json
{
  "type": "tool_result",
  "tool_use_id": "toolu_render7",
  "status": "error",
  "is_error": true
}
```

First, `"error"` is not a valid `status`. The API accepts `running`, `completed` and `failed`, and anything else returns `Input should be 'running', 'completed' or 'failed'`.

Second, a block can't have both `status` and `is_error`. Delete `is_error`; setting it to `false` still triggers `` `status` and `is_error` cannot be sent together ``. If your SDK helper is what adds the field, write the block without the helper.

Third, a failed result takes text only. The screenshot causes ``all content must be type `text` if `is_error` is true``. Don't just remove it and leave `content` empty, because that returns ``content cannot be empty if `is_error` is true``. Both messages mention `is_error`, but they apply equally to `status: "failed"`.

This version fixes all three:

```json
{
  "type": "tool_result",
  "tool_use_id": "toolu_render7",
  "status": "failed",
  "content": [{"type": "text", "text": "Rendering failed: the font file was not found."}]
}
```

Best,
Marc